**Comparing three tool families in the QuickNode connector for Claude**

Beyond creating and deleting endpoints, the QuickNode connector for Claude offers three families of tools: endpoint security, rate limits, and monitoring with billing. Setting them side by side shows how their verbs and scope differ.

| Family | Count | Tools |
|---|---|---|
| Security | 4 | `list-endpoint-security`, `update-endpoint-security-options`, `create-security-rule`, `delete-security-rule` |
| Rate limits | 5 | `update-endpoint-rate-limits`, `list-endpoint-method-rate-limits`, `create-endpoint-method-rate-limit`, `update-endpoint-method-rate-limit`, `delete-endpoint-method-rate-limit` |
| Monitoring and billing | 5 | `list-endpoint-logs`, `get-endpoint-log-details`, `get-endpoint-metrics`, `get-rpc-usage`, `get-billing` |

**Security.** This family names two objects. Security options have an update tool, `update-endpoint-security-options`, while security rules have a create tool and a delete tool but no update tool of their own. The remaining member, `list-endpoint-security`, is the family's only list tool.

**Rate limits.** Two levels appear here. One tool, `update-endpoint-rate-limits`, has no reference to methods in its name. The other four are method-level tools, and together they cover the list, create, update and delete verbs.

**Monitoring and billing.** Every name in this group starts with list or get; none starts with create, update or delete. Logs have two tools, one that lists them and one for log details. Endpoint metrics, RPC usage and billing each have a single get tool. Two of the five, `get-rpc-usage` and `get-billing`, omit the word "endpoint" from their names.